A football scouting product stores one row per helper while an agent reviews match reports, with the helper's name as a unique key and a column for its stage. Inserts fail on duplicates, and the stage column never fills.

Both assumptions break in Claude Managed Agents (beta). In a workflow run, the execution of a program the agent wrote, each agent works in a session thread, and threads of one run can have the same `agent_name`. No event or field says which phase (a stage the workflow declares) a thread works in.

The table should be keyed on `session_thread_id`, which tells threads apart, and the stage column dropped. Progress belongs to the run as a whole: follow its `workflow_run.phase_started` and `workflow_run.phase_ended` events and store them per `workflow_run_id`.